Ten minutes is the extra wait after the first new objects show up in your bucket for a newly attached workspace. Anthropic's servers learn of the change at different times, so the workspace's Sealed Safety Data could still land in Anthropic-managed storage in the meantime. Stick to test requests that contain no sensitive data until you have seen objects and the 10 minutes have passed. This sequence applies to customer-owned storage for Enterprise Frontier Safeguards (EFS), a Claude Platform beta.